"Quick Probes" is step 6 of the Video SDK Linux 5-Minute Preflight Runbook in the Zoom plugin of Anthropic's knowledge-work-plugins repository. It names three results to confirm in a Zoom Video SDK integration on Linux:

- Token issuance and the join flow succeed once end-to-end.
- Audio/video publish-subscribe operations complete with the expected callbacks.
- Leave/rejoin works without leaked listener or stream state.